A fiction-writing app has a second Claude model lined up for declined requests. A tester receives a polite paragraph saying that Claude won't write a certain scene, and files a bug because the second model never ran.

No bug exists here. The Claude API has more than one kind of decline. A classifier refusal comes from the safety checks that run on requests and responses, and it sets `stop_reason` to `refusal`, with `stop_details` explaining it. An answer that declines in ordinary text is different, and it doesn't trigger fallback, the resending of a request to another model. To tell which case occurred, the developer reads `stop_reason` before the content. In the Python SDK, the tester's paragraph would print from the second branch:

```python
if response.stop_reason == "refusal":
    print("This request was declined.")
else:
    for block in response.content:
        if block.type == "text":
            print(block.text)
```